**An app that deletes its oldest turns on every request**

Dropping a few old turns before each Claude API call invalidates the kept turns' thinking every time on preserved thinking models such as Claude Sonnet 5.6, where thinking depends on unchanged earlier history. One big cut now and then costs less reasoning than many small ones. After any cut, with or without a summary written by your code, either strip the thinking from the remaining turns or send `"drop_block"`. If the aim is to clear old tool results, use context editing instead.